**The compaction call succeeded. Does that prove the thinking in my kept turns is still good?**

It doesn't. A compaction response from the Claude API (beta, header `compact-2026-09-04`) tells you nothing about whether the kept thinking holds. Kept turns are the ones that follow the compaction block, such as recent turns you left out of the compaction request.

You find out on the first request after the swap, when you send the block followed by those turns to a model that runs the prefix check, for instance Claude Fable 5.1. That check compares returned thinking with the conversation that produced it. To get a clear signal in tests, set `thinking.block_binding.prefix_mismatch_behavior` to `"error"` and add the `thinking-binding-controls-2026-08-01` beta header. A failing block then produces a 400 error on that request.